Work estimated at 231 person-days was finished in 13 days when a single product team at Salesforce migrated 33 API endpoints. Anthropic's case study "Re-engineering how a global enterprise builds itself" summarized the outcome as 18x faster. The 231 figure was the team's own estimate, and the migration was carried out with a rule framework based on Claude.